Minutes-long run time shows up in this Messages API tool definition only as plain prose in the description; no field flags the tool for deferred results:

```json
{
  "name": "run_tests",
  "description": "Run the test suite of one package. A run takes minutes.",
  "input_schema": { "type": "object", "properties": { "package": { "type": "string" } }, "required": ["package"] }
}
```

A name, a description and an object schema with a required `package` string form a regular custom tool. That is all `run_tests` needs in its own definition for async tools on Claude Opus 4.8 and newer models, though the request also declares the wait tool.